**Q: With the Claude API I pass model names as strings like `claude-opus-5-5`. Same thing in the Swift package for Apple's Foundation Models?**

Not quite. In the beta `ClaudeForFoundationModels` package, model identifiers are values of the `ClaudeModel` type, and you normally use a compiled-in constant:

```swift
ClaudeLanguageModel(name: .opus5_5, auth: auth)
```

Here `auth` is your credential. The constants mirror API model IDs, so `.opus5_5` is `claude-opus-5-5`, and each constant also carries that model's capabilities. New models ship as new constants in package releases. For an ID that isn't compiled in yet, you can construct a `ClaudeModel` with explicit capabilities.